Picture a workflow that begins in one desktop app, continues in a second, and ends with a check that the screen looks right. Or consider legacy software that can only be operated through its windows and menus because no API exists. Narrower tools have no way into these graphical interfaces. Such tasks, which demand arbitrary GUI interaction, are the situations in which a Claude Platform agent has good reason to use the computer use tool.